"Fold, don't append" is the rule the `/pre-meeting` skill of Claude for Financial Advisors sets for portfolio analytics results. They become content inside the prep document's Portfolio Review as three separately labelled pieces: **Volatility & risk drivers**, **Stress test impact** and **Allocation vs. closest model**. They never form a trailing section of their own. Each piece is independently omittable, so a read that didn't come back is left out without dragging the other two with it. Fund-health ideas and risk flags go into Talking Points as plain-English points.